**Q: Our legal department's advice emails should be privileged in an EU competition proceeding just as our outside firm's are, correct? I'm asking how the privilege-log-review skill treats it.**

Not correct, according to the privilege-log-review skill in the litigation-legal plugin of Anthropic's claude-for-legal repository. It cites *Akzo Nobel Chemicals v. Commission* (C-550/07 P) for the position that communications with in-house counsel are not privileged in EU competition (DG COMP) proceedings. As the skill describes the case, the CJEU held that privilege applies only to communications with independent external lawyers. The skill draws the consequence that in-house counsel documents are compellable if the matter involves EU competition or state aid.